`chat_message:write` is a Zoom classic OAuth scope, an app permission described as "View and manage current user's team chat messages". In the Zoom plugin's `classic-scopes.md` (anthropics/knowledge-work-plugins), its associated APIs are Send a chat message, Update a message, Delete a message, React to a chat message, Mark message read or unread, Send a chat file, Upload a chat file, Create a reminder message, Delete a reminder for a message, Add or remove a bookmark, List bookmarks, List scheduled messages, Delete a scheduled message, Get a message, Get a forwarded message and List user's chat messages.